Complaints about slow replies reach the developer of a restaurant-reservation bot, who stores token counts for every Claude API call but not how each call was handled. He wants one more log column that separates prioritized requests from the rest.

The value is already in the object he logs. The `usage` object of a Messages API response includes `service_tier`, the service tier assigned to the request, next to the token counts:

```json
{
  "usage": {
    "input_tokens": 410,
    "cache_creation_input_tokens": 0,
    "cache_read_input_tokens": 0,
    "output_tokens": 585,
    "service_tier": "priority"
  }
}
```

Here `"priority"` means Priority Tier, in which requests are prioritized over all others. Saving that field with each complaint shows which tier served the call. Service tiers are legacy, and Priority Tier is available only to organizations with an existing capacity commitment, which is no longer sold.